At Haruto Ramirez's company, the Claude apps gateway and its Postgres database restart together, and the database tends to come up a few seconds after the gateway. The gateway kept exiting at boot as a result.

Claude Code 2.1.274 addressed this in three ways. The gateway now tries its first Postgres connection up to three times before exiting, so a database that becomes reachable a few seconds late no longer fails the boot. The gateway config also gained `store.connect_timeout_seconds`, which lengthens the Postgres connect timeout from its default of 5 seconds. And when the database really is unreachable, the boot error now points to `store.postgres_url` and the configured timeout.

Haruto updates, raises `store.connect_timeout_seconds` above 5 for his slow network, and checks `store.postgres_url` if the error still appears.